At a container port, a berth-scheduling agent loops through many API calls: it looks up tides, sends the results back, and repeats. The developer allowed one consultation with a stronger model and expected a fresh one on each call. From the second call on, attempts return `max_uses_exceeded`.

The agent's advisor tool, a Messages API beta (header `advisor-tool-2026-03-01`) that lets an executor model consult an advisor model, counts `max_uses` over a whole turn. A turn may stretch over several requests. A request continues the current turn in two cases: it resumes after `pause_turn`, or its last message holds only `tool_result` blocks. The tide lookups are the second case, so the earlier advisor call still counts. Raising `max_uses` gives the loop more room.

Resuming with a resumption token (Resumable Messages, beta) differs: there the cap applies to each request rather than to the turn.